`org_limit` is a field on each item of the `limits` array in a response from the Claude API's beta List Workspace Rate Limits endpoint (`GET /v1/organizations/workspaces/{workspace_id}/rate_limits`). It holds the organization-level value for the same limiter type as the item and is provided for reference. Its type is number or null, with `null` appearing when the organization has no limit configured for that limiter type.